Years of contracts, call sheets and shot lists have piled up in a wedding photographer's downloads folder under unhelpful names. She would like help sorting them, but she worries about an assistant shuffling things around while she isn't looking.

Claude Desktop with the Filesystem Server, a local Model Context Protocol (MCP) server that runs on her computer, suits the job. It gives Claude tools for four kinds of work:

- reading file contents and directory structures
- creating new files and directories
- moving and renaming files
- searching for files by name or content

She can therefore ask Claude to find the contracts, make a folder for them and move them in. Every action requires her explicit approval before it runs, so she keeps control over what Claude accesses and modifies and can deny any request she dislikes.